A long prompt doesn't need to be pasted again when a Claude Code turn ends because the API never started responding. Claude Code keeps the original message in the conversation, and typing `try again` is enough for another attempt. One occurrence calls only for that resend, while repeated occurrences should be handled as a problem with the network or a proxy. The error in question reads `API Error: No response from API`, shown when no response headers arrive before the deadline.